**A `claude_code` permission on an organization**

A role permission that allows the action `claude_code` on a resource of type `organization` is expressed in the Claude API as `"action": "claude_code"` together with `"resource_type": "organization"`. The resource is identified by a UUID in `resource_id`, in this case `a1b2c3d4-e5f6-4789-a012-3456789abcde`. These sample values come from the example 200 response to `GET /v1/compliance/organizations/{org_uuid}/roles/{role_id}/permissions`, the endpoint called List Compliance Role Permissions.